# `quickEntryScreenshotsEnabled` and `quickEntryFileSharingEnabled` in Claude Desktop

`quickEntryScreenshotsEnabled` and `quickEntryFileSharingEnabled` are boolean managed configuration keys added in Claude Desktop v3.6556.1 (2026-10-22). The first allows screenshots of the screen and other apps. The second allows sharing files open in other apps. These are the MDM names for plist or registry deployment, while local-file and bootstrap configuration nest them under `workspace.quickEntry`:

```json
{
  "workspace": {
    "quickEntry": {
      "screenshotsEnabled": "<boolean>",
      "fileSharingEnabled": "<boolean>"
    }
  }
}
```